Keeping a 1M token context window on the Claude API past April 30, 2026 meant changing models for users of Claude Sonnet 4.5 or Claude Sonnet 4. Anthropic said so on March 30, 2026 and pointed to Claude Sonnet 4.6 and Claude Opus 4.6, where the full window needed no beta header and carried standard pricing. On the older pair, anything above the standard 200k tokens would fail with an error once the beta ended. The header that would stop having any effect there was `context-1m-2025-08-07`.